The payload of a Claude Managed Agents webhook is thin. It holds the event type and the IDs of the resources involved, and it does not hold the resource itself. A handler that receives one is expected to take the ID from the payload and fetch the resource from the API, which returns the current state. For a session event, that means retrieving the session.